**Returning developers to Claude Code after browser sign-in**

Once a developer signs in with a company account to reach an LLM gateway (Claude Code v2.1.347 or later), the identity provider needs a registered address to send them back to. Providers that insist on an exact port, Okta among them, take a chosen port such as `53180`, giving `http://127.0.0.1:53180/gateway-sign-in/callback`. Microsoft Entra ID takes the form with no port, `http://127.0.0.1/gateway-sign-in/callback`, entered under **Mobile and desktop applications** or, if the portal rejects it, in the app manifest as a public-client redirect URI. This value is the redirect address of the Claude Code client.